A tunnel URL, such as one from ngrok or cloudflared, can break a Zoom App when it changes. The Zoom plugin's Zoom Apps SDK troubleshooting guide names a changed tunnel URL as the cause when an app works and then stops. The fix it gives is to update every Zoom Marketplace URL that points at the tunnel domain, including the home page and the redirect URLs.